# Edits and non-edits: how preserved thinking treats conversation history

Preserved thinking is a check in the Claude API that applies to Claude Fable 5.2, Claude Mythos 5.2, Claude Fable 5.1, Claude Mythos 5.1, Opus 5.5+, Sonnet 5.5+ and Claude Haiku 5.5. The `signature` on each `thinking` block records the system prompt, tools and messages that preceded it. When the transcript is sent back, the API recomputes that record, and a mismatch either drops the reasoning after the edit point (`drop_block`) or fails the request (`error`).

Several changes that look harmless count as edits.

**Touching an old reminder.** Once a reminder has gone out, changing its words, regenerating it from the application's current state, or removing it invalidates the thinking that followed. Every mid-conversation `role: "system"` message is therefore stored with the transcript and replayed, in sub-agent transcripts as well.

**Removing a cleared message.** A turn-scoped system message, sent with `"clear_at": "next_user_message"` under the beta `mid-conversation-system-clear-at-2026-08-21`, renders nothing and consumes no input tokens after it clears. It remains in the checked record, so each earlier copy stays in place byte for byte.

**Shrinking old content.** Tool results, documents and images get their final size before the first request that includes them: the output is truncated, the image downscaled, the tokens counted. A client that trims them afterwards has edited the history.

**Reconstructing messages.** Passing history through ORM objects, dataclasses or a "normalize" step lets interior whitespace, number formatting, key coercion and string-versus-block shapes drift. Storing the bytes that went over the wire avoids the drift.

Two mechanisms reduce a long conversation without counting as edits, because the check compares the conversation as the client sent it. These are server-side context editing (tool-result clearing and thinking clearing) and server-side compaction.